# Code review: a request router for Claude API traffic

**Change under review.** The router sorts work into three queues: live chat, an overnight tagging job and a coding agent. It reads model limits from a hand-written table.

**Comment 1: replace the table.** Hand-copied limits need manual upkeep. The Claude Models API reports `max_input_tokens`, `max_tokens` and a `capabilities` object for every available model, so the router can discover what a model supports programmatically.

**Comment 2: fast mode is requested for every queue.** Fast mode gives up to 2.5 times more output tokens per second, only on supported models, and at premium pricing. Nobody waits on the overnight job, so the premium buys nothing useful there. Restrict it to live chat, if the speed is worth the price.

**Comment 3: the overnight job sends requests one by one.** Batch processing handles many Messages API requests asynchronously in one batch at half the standard price. The tagging job can accept asynchronous results and should move to it.

**Comment 4: one effort level for everything.** Effort controls how many tokens Claude spends on a response, trading thoroughness for token efficiency. Short tags and multi-step code changes need not share a level. If the agent must change level partway through a conversation, per-message effort does so for later turns with a per-message `output_config` and keeps the prompt cache.

**Comment 5: the agent always uses the most capable model.** Evaluate the advisor tool. It lets a faster executor model do the generating and consult a more capable advisor model mid-generation when it needs a plan or a course correction.